At a cookbook publisher, a coordinating agent farms out chapters to assistants that test conversions and check ingredient prices. The developer worries that an assistant stuck on a price request will go unnoticed, and plans a separate watcher for each one.

Claude Managed Agents (beta) already surfaces these requests. In a multiagent session, the assistants are subagents, and the server cross-posts a subagent's blocking events to the primary thread. A blocking event is a tool call that needs your answer, such as a custom tool call or a confirmation request under a permission policy. A client following the primary thread sees it there.

The answers are the usual ones. Send `user.tool_confirmation` when the call's `evaluated_permission` is `ask`, and send `user.custom_tool_result` after running an allowed custom tool. The session continues once every blocking call is resolved.